**I'm heading abroad next month and was hoping the Claude app on my Android phone could help with a language I don't speak. Does it do translation?**

It does. Anthropic lists multilingual processing as a feature of the Claude Android app, and describes it as real-time language translation. The stated purpose is twofold: helping you communicate, and helping you translate aspects of the world around you. Translating menus while traveling is one of the example uses Anthropic gave when it announced the Android app on July 16, 2024.